**Interview question: how should a large handbook reach Claude?**

*Prompt.* An assistant built on Claude's Messages API answers questions all day about one large employee handbook, a PDF. Staff sometimes attach their own files too. Describe how each file should be supplied.

*A strong answer.* The handbook belongs in a `document` content block, which has three kinds of source: a URL for a hosted PDF, base64-encoded data for a local PDF or one lacking a URL, and a `file_id` from the Files API. A file that is both large and reused matches the third kind. Uploading it and citing the `file_id` keeps each request payload small.

*Follow-up: does that choice hold everywhere?* It does not, and the platform should be checked before anything else. Amazon Bedrock, Amazon Bedrock (bedrock-runtime) and Claude Models on Google Cloud (Google managed) accept only base64 sources. On Microsoft Foundry, `file_id` sources need a Hosted on Anthropic deployment.

*Follow-up: does the Files API make any size safe?* No. A request with a large PDF can fail before the page limit even when it uses `file_id`. Splitting the handbook into sections is the thing to try.

*Follow-up: an employee attaches a .docx and a .csv.* The two are treated differently. Binary formats such as .docx and .xlsx are unsupported in document blocks and need conversion to text or PDF. Plain text files such as .csv, .txt and .md work directly, once uploaded to the Files API with MIME type `text/plain` and referenced by `file_id`.

*What weak answers miss.* They often forget that the source type depends on the platform, or they treat every office format as though it were a PDF.